**I believe Zoom sends webhooks when individual people come and go, not only when a meeting starts and ends. Correct?**

Correct. The webhook server example in the partner-built Zoom plugin (`anthropics/knowledge-work-plugins`) lists `meeting.participant_joined` for a participant joining and `meeting.participant_left` for a participant leaving. They are two of the seven meeting events in its list of common Zoom webhook event types. `meeting.started` fires when a meeting begins and `meeting.ended` when it ends. The other three cover the meeting itself: `meeting.created` when it is created, `meeting.updated` when its details change, and `meeting.deleted` when it is deleted. The list covers common events only, and the example refers readers to the webhooks skill for the complete catalog.